**A build pipeline job and a Monday morning chore**

Fatima, a DevOps engineer, has two goals. Her build pipeline should call Claude Code from a script, and she also wants a dependency review every Monday. She uses the Code tab in Claude Desktop and is looking for a way to invoke it from a shell script.

No such way exists, because Desktop is interactive only. Scripting and automation belong to the Claude Code CLI, through the `--print` flag or the Agent SDK, and neither is available in the Code tab. The pipeline job therefore needs the CLI's `--print` or the Agent SDK.

The Monday review can go either way. With the CLI, recurring work relies on cron jobs or CI pipelines. Claude Desktop has scheduled tasks for recurring work, so Fatima can set up the weekly review in the app without a cron job.